`evals/golden.jsonl` and `evals/routing_accuracy.jsonl` are the two evals in the support-desk example of anthropics/single-agent-loop-kit. The first grades task completion end to end, and the example's answer key says it should be reused as the main metric. The second, an older eval, grades which subagent was picked first. That measure stops meaning anything once subagents fold and the system no longer routes to them.